**If I make a Claude agent in Notion, can everyone in my workspace see it right away?**

No. In Notion's External Agents feature, which Notion built on Claude Managed Agents (Anthropic's suite of composable APIs for building and deploying agents at scale), a new agent starts out private. Notion product manager Eric Liu told Anthropic that every agent you create "is locked down from a permission standpoint by default." Teammates get access only when you share the agent explicitly. Liu gave this default as part of his answer on how Notion makes sure agents act safely when teams run many of them, mostly on triggers.